**Giving Claude one of your own functions**

An online bookshop's developer, Ines, has an async Python function that looks up stock levels. She currently pastes its output into prompts by hand and would rather let her agent call it when needed.

In the Python Agent SDK, a custom tool is created with the `@tool` decorator, and its definition is an `SdkMcpTool`, the dataclass for an SDK MCP (Model Context Protocol) tool. `name` is the tool's unique identifier and `description` is human-readable text. `input_schema` is a type or a dict used to validate input. `handler` is the async function that executes the tool and returns a dict, which is where her stock lookup belongs. `annotations` is optional. Custom tools work with both `query()` and `ClaudeSDKClient`.

```python
@dataclass
class SdkMcpTool(Generic[T]):
    name: str
    description: str
    input_schema: type[T] | dict[str, Any]
    handler: Callable[[T], Awaitable[dict[str, Any]]]
    annotations: ToolAnnotations | None = None
```